**I fixed my published skill. Why doesn't everyone have the change?**

*I published my skill to our Claude Team organization and an Owner added it for everyone. I've since corrected a threshold in it. I thought updates went out automatically, like when I share a skill with teammates.*

Publishing works differently from sharing. When you share a skill with teammates by selecting **Share**, those who turn it on get your updates. Once a skill or plugin is published to a Team or Enterprise organization, your later edits reach everyone only when you publish it again. To send out the corrected threshold, publish the skill a second time. Until you do, the edit doesn't reach the whole organization.